**`Resumed sessions need Amazon Bedrock's own address, which isn't set on the host.`**

`Resumed sessions need Amazon Bedrock's own address, which isn't set on the host.` is an error that Claude Desktop shows when a saved session fails to resume in an SSH remote session. Before Claude Desktop 19.9903.0, the message starts with `A resumed session can only use Amazon Bedrock's own address`. Applying a fix on the host is one response. The user can instead start a new session, or resume this one in a terminal on the host.